A new administrator at a manufacturing company inherited a Claude Code policy. He searched a laptop's system directory for the policy file, found none, and started drafting a fresh set of rules in case the console used a different vocabulary.

Neither step was needed. Claude Code's managed policy keys are identical across all delivery mechanisms, and they are the same keys as in `settings.json`, although a few are tied to particular sources. What changes is where each mechanism stores the policy and in what shape. His company uses server-managed settings, in which Anthropic's servers, or the organization's own gateway, hold the policy. Claude Code keeps a local cache of it that it can apply at startup. To change the rules, he edits them in the claude.ai admin console or on the self-hosted Claude apps gateway.